A travel-planning app built on the Claude API can use online information without hosting a search backend or a page downloader. Issuing queries, retrieving pages and processing the results are all handled automatically by Claude on the server side once two tools are declared. They are web search and web fetch, and each takes a single definition in the request's `tools` array.

```json
[
  { "type": "web_search_20260318", "name": "web_search" },
  { "type": "web_fetch_20260318", "name": "web_fetch" }
]
```